A bookkeeper unzips her Claude data export on a new computer and clicks the link to a budgeting artifact she made. It doesn't open, and she wonders whether the file was damaged.

The links in a Claude export have conditions of their own. To open one, she has to sign in with an active Claude account that has access to the artifact, so the first check is which account she is signed in with. A link also won't open if the artifact is no longer available. Since the export gives a link and leaves out the artifact's text and files, it isn't a personal copy. To keep one, she should open the artifact in Claude and then export or download it, if that option is available.